Opening Personal Finance without the people nearby seeing one's balances became possible for Claude users with individual accounts, according to a Claude changelog entry dated December 18, 2026. That entry, which carried a Beta label because Personal Finance itself is in beta, announced the feature that does this as now available. Its name is privacy mode for Personal Finance.